**Verifying the offline Claude Desktop `.deb` with `gpg --assert-signer`**

`gpg --assert-signer` checks that the offline Linux package of Claude Desktop on third-party (3P) was signed with Anthropic's key. Administrators run this check themselves, because `apt` doesn't check the signature of a downloaded file. On the computer that downloaded the package and its `.asc` signature, with `gpg` 2.4.1 or later, import the signing key and verify:

```bash
curl -fsSLO https://downloads.claude.ai/claude-desktop/key.asc
gpg --import key.asc
gpg --assert-signer 31DDDE24DDFAB679F42D7BD2BAA929FF1A7ECACE \
  --verify claude-desktop-offline.deb.asc claude-desktop-offline.deb
```